Listed models in `fallbacks` (server-side fallback, beta on the Claude API) must each handle certain features when the request uses them: accepting forced tool use, supporting async tools, and supporting `system` messages. Default routing, the `"default"` value, skips models without async tools support. The `system` message requirement comes from mid-conversation changes and from per-message effort, which both rely on such messages. Claude Sonnet 5 doesn't support them. Claude Opus 4.8 ignores per-message effort and raises no error.